The Tunnels API is a part of the Claude platform API whose endpoints sit under the path `/v1/tunnels`. Anthropic lists its status as research preview, and under that status the API may change without a deprecation period. It also requires a specific beta header, named `anthropic-beta`, on its requests:

```
anthropic-beta: mcp-tunnels-2026-06-22
```

The header value is `mcp-tunnels-2026-06-22`, and the requirement covers both the tunnel endpoints and the tunnel certificate endpoints.